**Totals and action rows compared in the Common Room manager-report skill**

The manager-report skill, part of the partner-built Common Room plugin in anthropics/knowledge-work-plugins, gives Claude two views of rep activity through `commonroom_query_analytics`: server-side totals and drill-down rows, which list single actions.

| | Totals | Drill-down rows |
| --- | --- | --- |
| Unit | A count for a group | One action |
| Failed sends | Counted in `recordsAddedToSep` | Included, with `status` shown |
| Who the contact is | Not listed | Email, domain, `recordId` |

**What totals offer.** `contactsResearched` covers contacts a rep viewed, emailed, opened profiles of, or copied the email or phone of. `recordsActioned` covers records a rep messaged, sent somewhere, completed a task for, or changed segment status on. Both accept `rep`, `team`, `segment` or pairs of these as groupings. `recordsAddedToSep` counts contacts sent to each destination, whether or not the send succeeded, and needs `sepDestination` in its grouping.

**Where totals overlap.** A team total adds up per-rep values, so one contact worked by two reps contributes two. The `records` metric counts a record once per rep per period, which means the weekly rows can sum to more than the whole window's total.

**What rows offer.** A row carries the date, rep, action type, play, destination, `status`, contact email, domain and `recordId`. Names and titles require a further lookup: `list_objects` with `id` and `properties: ["fullName","title"]`. Because that lookup takes one call per contact, the skill limits it to the rows actually shown.